"Nothing has failed yet, so why touch it?" asks the lead of a team whose agent grades practice essays for a test-prep site. A script in the agent's sandbox calls Claude directly, using an access token instead of an API key.

The agent runs on Claude Managed Agents (beta, header `managed-agents-2026-04-01`) in a `limited` cloud sandbox, and the Claude API rejects some calls made by code running there. Working calls today prove little: before December 14, 2026, the API still accepts many of the calls that fail from `limited` sandboxes. The team should move those calls out of the sandbox ahead of that date.

The token is no exemption either. Credentials other than API keys can fail on the same calls, so the migration has to cover Claude API access tokens and other Claude credentials along with ordinary keys.